**I keep guessing selectors for my JavaScript app and getting them wrong. Does Anthropic's webapp-testing skill have a method for looking before clicking?**

It has one, called reconnaissance-then-action. The webapp-testing skill in the anthropics/skills GitHub repository prescribes it for a dynamic web app whose server is already running, and it has four steps.

First, the Playwright script navigates to the app and waits for the `networkidle` load state. Second, it takes a screenshot or inspects the DOM, the page's structure as the browser has rendered it. Third, selectors are identified from that rendered state. Fourth, actions are executed with the discovered selectors.

The wait in the first step is written like this:

```python
page.wait_for_load_state('networkidle')
```